An analytics SaaS company gives its larger customers their own infrastructure. Platform engineer Ingrid has a gateway script that opens each MCP (Model Context Protocol) call to read the customer identifier, and she wants to retire it.

SEP-2243 (created 2026-02-04, status Final) covers multi-tenant routing on Streamable HTTP. In its example, the `query_analytics` tool marks its `tenant_id` string parameter with `"x-mcp-header": "TenantId"`, an annotation telling clients to mirror the value into a header:

```http
POST /mcp HTTP/1.1
Content-Type: application/json
Mcp-Session-Id: 1f3a4b5c-6d7e-8f9a-0b1c-2d3e4f5a6b7c
Mcp-Method: tools/call
Mcp-Name: query_analytics
Mcp-Param-TenantId: acme-corp

{
  "jsonrpc": "2.0",
  "id": 5,
  "method": "tools/call",
  "params": {
    "name": "query_analytics",
    "arguments": {
      "tenant_id": "acme-corp",
      "metric": "page_views",
      "start_date": "2026-01-01",
      "end_date": "2026-01-31"
    }
  }
}
```

With `Mcp-Param-TenantId: acme-corp` visible, the platform can route the request to that tenant's infrastructure. Ingrid verifies the details against the current MCP specification, because changes after finalization are not reflected in the proposal.